`mount_path` sets the directory that a GitHub repository is cloned into in a Claude Managed Agents (beta) session sandbox. It is an optional field of the `github_repository` resource, names a location under `/workspace`, and falls back to `/workspace/<repo-name>` when omitted. The Java and PHP spelling is `mountPath`, and C# and Go use `MountPath`. In Python:

```python
{
    "type": "github_repository",
    "url": "https://github.com/org/repo",
    "mount_path": "/workspace/repo",
}
```